**Timestamped command records with Python's `logging`**

To get a timestamped line for each command and a 200-character sample of its output, a Python application running the Claude API bash tool (`bash_20250124`) can configure `logging` at `INFO` level and wrap its bash `session` object. One caution applies: unless redirected to a file or a logging pipeline, these lines land on `stderr` and are not kept. The sample wrapper is named `execute_and_log`.

```python
import logging

logging.basicConfig(level=logging.INFO, format="%(asctime)s %(message)s")


def execute_and_log(session, command):
    """Run a command in the session and keep an audit record of it."""
    logging.info("command=%r", command)
    output = session.execute_command(command)
    logging.info("output=%r", output[:200])
    return output
```